Escape-room players grow restless in the seconds between asking for a hint and seeing it on the wall screen. The developer has already trimmed the system prompt of the hint agent, built on Claude Managed Agents, and wants to know whether a quicker setting exists.

Fast mode is that setting. It is switched on with `speed` in the agent's `model` field, which must be an object instead of a bare model ID:

```json
{
  "name": "Hint giver",
  "model": {"id": "claude-opus-5-5", "speed": "fast"}
}
```

It works only on a model that has fast mode, such as `claude-opus-5-5`, so confirm support before changing the `id`.

The same object also carries `effort` and `inference_geo`. When an agent update supplies `model`, the `speed` field is replaced along with the object, so keep `"speed": "fast"` in it. A per-session `model` override likewise replaces the object in full.